Kofi is building a meal-planning tool for athletes on top of Claude. He wants to show Claude a model answer, but writing a flawless meal plan from scratch takes time he doesn't have. Meanwhile, he has a report from his last round of testing, with rows listing each test case, its criteria, Claude's output and a score.

That prompt evaluation report is where good examples can come from. An example is a sample input/output pair placed in the prompt to guide Claude's responses. Kofi looks for responses that scored 10, or the highest available score if none reached 10, and uses those input/output pairs as examples.

Between a row scored 10 and a row scored 8, he takes the 10, placing its test case in `<sample_input>` tags and its output in `<ideal_output>` tags. This helps Claude understand what "perfect" output looks like for his use case.